**Connect tokens and setup tokens follow the API key setting**

Connect tokens and setup tokens for MCP tunnels in Claude Enterprise are governed by the organization's setting that allows new API keys. When that setting blocks them, claude.ai shows an Owner the message **Creating tunnel tokens is turned off for this organization**. Your Anthropic account team can tell you how to allow new API keys. Tokens that already exist continue to work until their expiry, so raise the question before a connect token expires.